**Q: One Claude Approvals policy file is shared between github.com and our other GitHub host. How do I write teams and bots so the names resolve on both?**

List each login and team once per host, with a prefix that says which host it belongs to. Use `github:` for github.com and the hostname for any other host:

```yaml
[github:acme/security, acme.ghe.com:corp/security]
```

Bots follow a host-first order. For any bot other than `bot:claude` and `bot:github-actions`, put the host ahead of the `bot:` part:

```yaml
github:bot:renovate
```

These prefixes are for a `.claude/approvals.yml` that is shared across GitHub hosts. On a single host, write the names with no prefix, as in `acme/security`.